The Roam Research connector's tool list in the Claude marketplace includes tools whose names point to creating and changing content in a Roam graph. Pages have `create_page`, `update_page` and `delete_page`. Blocks have `create_block`, `update_block`, `move_block` and `delete_block`. The list also contains `add_comment`, `append_to_daily_note` and `setup_new_graph`. The connector lets Claude work directly with the Roam Research graphs a user selects.